A supervising partner receives a reviewed list of withheld documents with a dozen rules and cases cited in it. She cannot tell which came from a legal database, which her associate typed in, and which the AI recalled.

The privilege-log-review skill, part of the litigation-legal plugin in Anthropic's claude-for-legal repository, answers this with source attribution. It tells Claude to tag every rule reference and authority in the review output with where it came from:

- `[Westlaw]`, `[CourtListener]`, `[Trellis]`, `[Descrybe]`, or the MCP tool name, for citations retrieved from a legal research connector
- `[web search — verify]` for web-search citations
- `[model knowledge — verify]` for citations recalled from training data
- `[user provided]` for citations the reviewing attorney supplied

With these tags, a case her associate supplied is marked `[user provided]`, and one recalled from training data is labeled as needing verification.